**What happens to old sessions after a pilot ends**

A marketing agency ends its trial of the coding interface in Claude Desktop on third-party (3P). The IT coordinator disables it and assumes that the trial's sessions vanished from staff laptops at the same moment, so she crosses "clean up" off her list.

That assumption is wrong. Setting `isClaudeCodeForDesktopEnabled` to `false` turns off Code, the embedded Claude Code interface, so that users can no longer open it. It doesn't delete Code sessions or their conversations on users' devices.

For cleanup, the fitting key is `codeSessionRetentionDays`. When it is set in the Claude Desktop on 3P configuration, the app deletes Code sessions and their conversations after a period without activity, and it still does so once Code is turned off. The coordinator should check whether her configuration sets that key and add it if it doesn't.